**Will downloading a member's own plugin leave a trace?**

*Before I pull the files of a plugin that an employee built in Claude Enterprise, I'd like to know what gets logged.*

It can be logged. When you download a member-owned plugin's archive through the Plugins API, the Compliance API Activity Feed can record a `claude_plugin_archive_accessed` event. The event identifies your key as an `api_actor`, the plugin and its marketplace, the version, and the owning member. Everything is given by ID, with no names. Downloading again can add another event each time.

The feed is not a complete list of downloads. The API returns the files even when the feed records nothing, and downloads of organization-owned plugins' archives are not recorded there at all.